Three department heads at a medical supply distributor want three different things from the same AI tool. The sales lead wants reps ready before customer calls, the controller wants help digging into the numbers, and the people operations lead wants less effort spent on leave requests and expense claims. Anthropic points to three Claude plugins: Salesforce (beta), NetSuite and Workday (beta). Each comes with built-in skills, so support for these jobs arrives with the plugin itself. According to Anthropic, sellers can use them to prep for a call, accountants can analyze financial data, and HR teams can handle time off and expenses. The sales lead and the people operations lead should note that the Salesforce and Workday plugins were labeled beta when announced, while NetSuite's carried no such label.